`claude-mythos-5-2` is the ID of Claude Mythos 5.2, which differs from Claude Fable 5.2 in who may call it. Access is limited to organizations verified through Anthropic's verification programs, for example the Cyber Verification Program. The model itself is the same one, with matching capabilities, limits, per-token pricing and API behavior, and the history-editing check on changed earlier turns is enforced for every account. An organization lacking that access should call `claude-fable-5-2`.